For a pipeline stage to mean the same thing in every deck a manager reviews, the whole team needs the same stage definitions. On Team and Enterprise plans, sharing a Claude territory project achieves that, provided any Project coordinator switch shown at creation was off. Two details matter: the team gains the ability to open the project's files, so customer files they shouldn't see belong elsewhere, and the chats you hold in the project remain unshared.